The owner of a small catering business has read about an AI product that can take work off her plate, but she has dozens of tasks and no idea which to begin with. She is tempted to plan a full overhaul of how her office runs before trying anything.

Anthropic's Claude Cowork product guide recommends a smaller first move: "Start with one real task this week. Hand it to Claude Cowork and see what comes back." For the caterer, that means picking a single piece of work she actually has to finish in the coming days, giving it to Claude Cowork, and looking at the result. The guide says that the habits it teaches compound from that starting point. For setup, it links to "Get started with Claude Cowork," a step-by-step guide that covers switching into Claude Cowork and assigning tasks.